**Q: My key check asked for a passphrase and then printed `key matches`. Good enough to deploy on an MCP tunnel in Claude Enterprise?**

No, a passphrase prompt means the server certificate check didn't pass. A pass requires all three results:

- **Trust:** `openssl verify` against `ca.crt` prints `tls.crt: OK`.
- **Hostnames:** the subjectAltName output of `tls.crt` shows each route's hostname, or the wildcard for your tunnel domain, as a `DNS:` entry.
- **Key:** comparing the public keys of `tls.crt` and `tls.key` prints `key matches` with no passphrase prompt.

That last comparison is:

```bash
[ "$(openssl x509 -in tls.crt -noout -pubkey)" = "$(openssl pkey -in tls.key -pubout)" ] && echo "key matches"
```

Whenever a result is missing, compare both the CA certificate and the server certificate with the certificate requirements, then issue a server certificate that passes.